A historical society has digitized a backlog of letters, and a volunteer programmer plans to loop over them on a Friday night, extracting people and their relationships with Claude. Nobody will look at the results before Monday.

A job like this fits the Message Batches API, which gives 50% off for work that can wait up to 24 hours. The Claude Cookbook guide "Knowledge graph construction with Claude" names it as a way to lower extraction cost when a knowledge graph (entities as nodes, typed relations as edges) is built from thousands of documents instead of a handful. The guide makes one extraction call per document with `claude-haiku-5-5`, so the volunteer has many calls and no hurry. The condition is the wait: the half price applies only to jobs that can tolerate up to 24 hours.